Call spans in the OpenTelemetry output of Claude Managed Agents nest under turn spans. For a session with async tools, when the API runs a call, that call's span is a child of the turn span in which the call runs. A turn span represents one period in the `running` status. Scripts have no span, so a script is not the parent, and a call that has no event gets no span at all. This behavior belongs to the Managed Agents beta, header `managed-agents-2026-04-01`.